At 40-48pt bold, the title is the largest text on a typical banking pitch slide. Below it sit the subtitle (a market definition or slide descriptor) at 18-22pt bold, the section header ("Key Projections", "Commentary") at 14-16pt regular, and the block label ("Segments Included", a "Definition" sidebar) at 12-14pt regular. These are typical ranges that give way to whatever the template specifies. They appear in the slide hierarchy table of the pitch-deck skill, published in Anthropic's financial-services GitHub repository.